**A signed request that seems to have no signature**

An exact-match lookup for `webhook-signature` finds nothing if a proxy has rewritten the name as, say, `Webhook-Signature`. An AI security server, the HTTPS service that returns Inference hooks verdicts for a Claude Enterprise organization, would then miss a header that is present. The names leave Anthropic in lowercase, yet re-casing along the way is allowed, so ignore case when reading them. The same holds for the other two signing headers, `webhook-id` and `webhook-timestamp`. Together the three implement the Standard Webhooks specification.